Common criteria first, subpopulation-specific criteria afterward: that is the order to use when a trial enrolls more than one study population. The inclusion and exclusion criteria shared across populations are defined up front, and each subpopulation's own inclusion and exclusion criteria come next. The ordering is set by the eligibility guidelines for Sections 5.1 and 5.2 of the NIH/FDA protocol template in the clinical-trial-protocol skill (anthropics/healthcare).